**Q: Just imported my memory into Claude. How do I check what it picked up?**

Your updated memory appears shortly after the import completes. Click the "See what Claude learned about you" button, and a new conversation starts with this prompt:

```
I updated my memory. What did you learn about me?
```

You can also review the individual memory entries, the pieces of key information Claude extracted from your pasted text, in the memory panel. Something may be missing, because memory imports are experimental and still in active development, and Claude may not always successfully incorporate imported memories.